A ski resort's agent wants today's lift status, which only the resort's Go backend can read. The backend has fetched it and now has to get the words back into the running conversation.

Managed Agents treats the output of a custom tool (one run by the client application) as an event sent to the session. In the Go SDK's beta API, the method is `client.Beta.Sessions.Events.Send`, and the event is an `anthropic.BetaManagedAgentsEventParamsUnion` with its `OfUserCustomToolResult` variant filled in. That variant holds `CustomToolUseID`, naming the call, and `Content`, holding the output.

```go
_, err = client.Beta.Sessions.Events.Send(ctx, session.ID, anthropic.BetaSessionEventSendParams{
    Events: []anthropic.BetaManagedAgentsEventParamsUnion{{
        OfUserCustomToolResult: &anthropic.BetaManagedAgentsUserCustomToolResultEventParams{
            CustomToolUseID: "sevt_abc123",
            Content: []anthropic.BetaManagedAgentsUserCustomToolResultEventParamsContentUnion{{
                OfText: &anthropic.BetaManagedAgentsTextBlockParam{Text: "Seven lifts are open."},
            }},
        },
    }},
})
```

One check precedes all of this. The call's `evaluated_permission` decides whether to proceed: an `ask` needs confirming before the tool runs, and a `deny` gets no execution and no result.